`client.beta.environments` in Python and TypeScript, and `client.Beta.Environments` in Go, hold the SDK methods for the environment lifecycle in Claude Managed Agents (beta). Each has six lifecycle methods. The archive method deserves care, as archiving an environment is terminal and cannot be reversed by any unarchive call.

```
Python / TypeScript                   Go
client.beta.environments.create       client.Beta.Environments.New
client.beta.environments.retrieve     client.Beta.Environments.Get
client.beta.environments.update       client.Beta.Environments.Update
client.beta.environments.list         client.Beta.Environments.List
client.beta.environments.delete       client.Beta.Environments.Delete
client.beta.environments.archive      client.Beta.Environments.Archive
```